**Where does the spending cap go in Claude Managed Agents? I already have an agent ID and an environment ID, and I'm using Python.**

It goes on the call that creates the session, as the `budget` argument:

```python
session = client.beta.sessions.create(
    agent=AGENT_ID,
    environment_id=ENVIRONMENT_ID,
    budget={
        "type": "limit",
        "max_list_cost": {"amount": "2500", "currency": "USD"},
    },
)
```

This Python SDK example caps the session's list cost, meaning its consumption priced at public list rates, at $25.00. Read `amount` carefully: it is in cents, so `"2500"` is twenty-five dollars and not twenty-five hundred. The `type` field has a single value and is always `"limit"`. Include `budget` in this create call if you want a cap at all, because adding one to an existing unbudgeted session returns a 400.